**Video Game Studio: an overview**

Video Game Studio is a plugin listed in the Claude marketplace on claude.com. Its listing describes what the plugin does in one sentence: "Tell Claude your game idea and play it minutes later: a finished browser game with levels, sound and a real ending." By that account, the user supplies an idea, the wait is a matter of minutes, and the result runs in a browser.

Under the heading of what is included, the listing names one item, a skill called `video-game-studio`. The skill's description states when it applies: it is for cases in which someone wants a game made or improved. It therefore covers a new game as well as further work on one that already exists, and the game may be 2D or 3D. The description closes with the claim that the skill "Makes it look finished."

The description also lists the kinds of game that the skill handles:

- platformer games
- racing games
- shooting games
- puzzle games
- quiz games
- card games
- arcade games

Two purposes are mentioned alongside these genres: a game may be intended as a present, or it may be meant for a website.

The word "finished" appears twice in the Video Game Studio listing. The plugin's summary uses it for the browser game as a whole, with its levels, sound and ending, while the skill's description uses it for how the game looks.